**Building a search-only agent**

To let a Claude Managed Agents (beta) agent search and read sandbox files and nothing more, disable all built-in tools first, then opt in one at a time with a policy for each. This Python toolset does that:

```python
{
    "type": "agent_toolset_20260401",
    "default_config": {
        "enabled": False,
        "permission_policy": {"type": "always_ask"},
    },
    "configs": [
        {"name": "grep", "enabled": True, "permission_policy": {"type": "always_allow"}},
        {"name": "read", "enabled": True, "permission_policy": {"type": "always_allow"}},
    ],
}
```

Should `write` be enabled next month without a policy, it inherits `always_ask`. Both the off state and that fallback live in `default_config`.